**Multi-line JSON and v2.1.295**

Version 2.1.295 of Claude Code is the minimum for a background hook whose JSON reply stretches over several lines. Layout on stdout matters too: a script that writes other text should give the JSON a single line shared with nothing else, and a script that writes nothing else simply outputs the JSON by itself. These are the output rules for the response of an async hook, a `type: "command"` hook with `"async": true`.